**Q: I've contributed to plenty of open-source projects, so my plan was to fork claude-plugins-community, add my plugin and open a PR. Any reason that wouldn't work?**

It wouldn't work, because pull requests opened directly against anthropics/claude-plugins-community are closed automatically. The repository is a read-only mirror, and all changes flow from Anthropic's internal review pipeline. The README names one route for submitting a community plugin: clau.de/plugin-directory-submission. A second point to weigh is that the repository is deprecated and will be archived and then deleted, with its README pointing users to claude.ai/plugins for finding plugins.